`OfAdaptive` is the variant of `anthropic.ThinkingConfigParamUnion` that selects adaptive thinking, where Claude chooses when and how much to reason internally. In the Anthropic Go SDK for the Claude API, sending it to Claude Opus 5, Claude Opus 5.5, Claude Opus 5.6 or Claude Sonnet 5.6 is equivalent to leaving `Thinking` out of `MessageNewParams`. The equivalence does not cover Opus 4.7 or Opus 4.8, where an unset field meant no thinking.

```go
adaptive := anthropic.ThinkingConfigAdaptiveParam{}
thinking := anthropic.ThinkingConfigParamUnion{OfAdaptive: &adaptive}
```